London and Tokyo were to host Anthropic's developer conference for the first time in 2026, according to what the company announced on March 18 of that year. San Francisco was the original location, as Anthropic said the event had launched there the year before. The conference in question is Code with Claude.